# Design note: who holds the AWS credentials in a Claude Desktop on 3P deployment

Five paths connect Claude Desktop on 3P to Claude models on Amazon Bedrock: a bearer token, in-app AWS sign-in, a named profile, identity provider sign-in, and the gateway provider. The choice turns on users' existing familiarity with AWS and on whether CloudTrail must identify individual users. Two of the paths put the AWS credentials in infrastructure that the organization already runs.

**Authenticating proxy.** When a proxy stands in front of Amazon Bedrock, the matching setting is `inferenceIdpOidc`, known as identity provider sign-in. A user signs in with the organization's identity provider. The proxy then calls Amazon Bedrock under its own AWS credentials, which makes the proxy the place where per-user identity is handled. No per-device prerequisite applies.

**LLM gateway.** When the organization already operates a gateway that speaks the Anthropic Messages API, the app should be configured with the gateway provider rather than with Amazon Bedrock. The app authenticates to the gateway alone, the AWS credentials stay in the gateway, and per-user identity is handled at the gateway. Devices again need no preparation.

**Runtime token.** One more mechanism covers organizations for which a long-lived key in the managed profile isn't acceptable. The `inferenceCredentialHelper` key names an executable, and that executable prints an Amazon Bedrock bearer token to stdout at runtime.

**Coexisting credentials.** If a configuration contains several Amazon Bedrock credentials, the first one present wins. Identity provider sign-in comes first, followed by in-app AWS sign-in, the named profile, the credential helper, and finally the bearer token. A configuration holding both `inferenceIdpOidc` and `inferenceCredentialHelper` thus uses identity provider sign-in. An explicit `inferenceCredentialKind` states the intended credential instead of leaving it to the order.